**`member_gained_count` is 0 on an artifact move in our compliance feed, so nobody new can see the artifact. Safe to conclude that?**

That conclusion doesn't hold. On a `claude_artifact_moved` activity from the Compliance API (`GET /v1/compliance/activities`), `member_gained_count` counts only people with whom the folder holding the artifact, or a folder containing that folder, was individually shared after the move when none was before. Its counterpart, `member_lost_count`, counts people with such individual sharing before the move and none after.

Neither number includes people reached only through a group or through organization-wide sharing. Zero therefore does not mean that nobody gained access, or that nobody lost it. People included in `member_lost_count` may also still have access to the artifact another way.